**Rotating or recovering the secret for self-hosted runners**

claude.ai shows the secret of a Claude Code self-hosted environment (public beta, Team and Enterprise plans) only once, so losing it means getting a new one, and a planned rotation works the same way. The order is: issue a new secret, distribute it to the runners that execute sessions on your hosts, then revoke the old one. Issuing and revoking both need the Owner role and both happen on the environment's **Configuration** tab, reached from claude.ai/admin-settings/cloud-environments. The button that starts it is **Issue new key**. A suspected leak has separate compromise steps instead.